`message.content` holds the output of a message returned by `client.messages.create(...)` in the Anthropic Python SDK. The output takes the form of content blocks, and every block has a `type`. For the reply text, a program iterates over the blocks, checks `block.type == "text"`, and reads `block.text` from the ones that match.

```python
from anthropic import Anthropic

client = Anthropic()

message = client.messages.create(
    max_tokens=1024,
    messages=[{"role": "user", "content": "Hello, Claude"}],
    model="claude-opus-5-6",
)

for block in message.content:
    if block.type == "text":
        print(block.text)
```